**`--trust-workspace false` and session settings**

`--trust-workspace false` makes the Claude Code self-hosted runner (public beta on Team and Enterprise plans) ignore a repository's `permissions.allow` and `additionalDirectories`, along with its hooks on v2.1.319 or later and its `model` and access-granting `sandbox.*` keys on v2.1.339 or later. Settings that sessions still need then belong in the `settings.json` of the host config directory, the directory whose startup snapshot the runner seeds each session from. Write the entries of `additionalDirectories` there as absolute paths.